**Four mistaken beliefs about history after a Resumable Messages fallback**

With Resumable Messages, a beta feature of the Claude API for models including `claude-opus-5-5` and `claude-haiku-5-5`, another model might be able to take over a turn that Claude refused. The `assistant` message then holds the refusing model's complete blocks, a `fallback` block that marks the switch, and the new model's output. Each belief below leads to a mistake in handling that message.

**"A tool call without a result has to be pruned before I send the history."** Leave it in. The API handles this case itself: it skips every result-less tool call that precedes a `fallback` block in the same `assistant` message.

**"If the call stays in the history, I should run it to supply the result."** A skipped call must not be executed. The same caution starts earlier, at the refusal: tool calls from a refused response are never to be run.

**"Text that the new model started over is dead weight, so I can trim or merge it."** Superseded text is removed from your display and nowhere else. Later requests include each complete block in the form the API delivered it, which rules out merging the two copies, editing the first one or dropping it from `messages`.

**"The beta header matters only until the takeover finishes."** Requests that come after the fallback still send `resumption-2026-10-08`.

The word *complete* sets the boundary of these rules. A block that the refusal cut off is incomplete. On a token retry the other model never sees it, and under server-side fallback it doesn't stay in `content`. In both cases, take the incomplete block off your display.